**Does Claude in Chrome download my Drive files, reorganize them, and upload them again?**

No downloading or uploading is involved. Claude in Chrome, the browser extension, operates Google Drive through the browser, using the same web interface that you would click through yourself. From there it can see your files, create new folders, and move files from one place to another. If you ask it to put scattered invoices into a Finance folder, for example, it creates that folder in Drive and moves the invoices into it directly.